The actvox-worker component of the ActVox plugin for Claude works one ActVox assignment or @mention that the user has named. It takes the item, does the work in the ActVox workspace, reads the result back and submits it for review. A condition applies to its use: actvox-worker is meant to run only after the user has picked a specific item.